The data retention requirement of Claude Opus 5.6 is something to check before deploying that model, whose ID is `claude-opus-5-6`, in Microsoft Foundry. Its hosting is also limited. Foundry has two hosting options for Claude, Hosted on Azure and Hosted on Anthropic, and Claude Opus 5.6 is available only under Hosted on Anthropic, where an Anthropic-operated service runs inference on Anthropic infrastructure.